Darnell, a QA engineer, wants his automatically created Jira Cloud tickets to have a body with one word in bold and a clickable reference to another ticket. He is unsure what shape the text must take.

In Jira Cloud's v3 REST API, an issue's `description` and its comment bodies use Atlassian Document Format (ADF), a JSON tree. The jira-api skill in Anthropic's claude-tag-plugins repository shows its structure: the root is a `doc` node with `version` 1 and a `content` array, block nodes such as `paragraph` hold `text` nodes, and formatting goes in a text node's `marks`. Bold is the `strong` mark, and a link is a `link` mark with an `href` in `attrs`.

```json
{"type": "doc", "version": 1, "content": [
  {"type": "paragraph", "content": [
    {"type": "text", "text": "bold", "marks": [{"type": "strong"}]},
    {"type": "text", "text": ", see "},
    {"type": "text", "text": "PROJ-99", "marks": [{"type": "link", "attrs": {"href": "https://..."}}]}
  ]}
]}
```